Where should the vault be located if you want the least delay when Claude uses your own encryption key? The question comes up while choosing an Azure Key Vault for customer-managed encryption keys (CMEK), before you create the key and give Anthropic access to it. For the lowest latency, select a vault in the `eastus2` region or the `northcentralus` region.